**Reading every page of per-user cost**

Collecting all rows of a Claude Enterprise per-user cost report can take several requests to the legacy `GET /v1/organizations/analytics/user_cost_report` endpoint. Each follow-up request repeats the original parameters exactly and adds one, `page`, set to the opaque cursor from the previous response. The loop ends when the response signals that no page remains, at which point the cursor is null. The signal is the boolean `has_more`, and the cursor is `next_page`.

```json
{
  "has_more": true,
  "next_page": "next_page"
}
```